**Q: My `always_ask` policy does nothing. I point `pathToClaudeCodeExecutable` at a `claude` binary we installed a while back. Related?**

Very likely. In the TypeScript Agent SDK, the `tools` list of `McpServerToolPolicy` entries on an in-process MCP server requires Claude Code v2.1.301 or later, as well as Agent SDK v0.3.301 or later. An executable older than v2.1.301 ignores the list. With such a binary, neither `always_ask` nor `always_deny` is enforced, and every call to the tool goes through the regular permission flow. Check the version of the executable that `pathToClaudeCodeExecutable` points at, because upgrading the SDK package alone doesn't meet the Claude Code requirement when you supply your own binary.